`high_risk` is the `reason_code` that Claude Managed Agents reports when the server, evaluating a tool call under the `auto` permission policy, judges it high-risk and denies it. The top-level `evaluated_permission` is `"deny"`. This `agent.tool_use` event shows such a denial for a `bash` command:

```json
{
  "type": "agent.tool_use",
  "id": "sevt_01pqr...",
  "name": "bash",
  "input": { "command": "rm -rf /workspace/reports" },
  "evaluated_permission": "deny",
  "evaluation": {
    "type": "auto",
    "evaluated_permission": { "type": "deny", "reason_code": "high_risk" }
  },
  "processed_at": "2026-03-25T14:05:12Z"
}
```